**Troubleshooting: a 400 after editing a tool description on the Claude API**

*Symptom.* An agent on Claude Opus 5.6 has run for many turns. A deploy rewrites one tool's description in `tools[]`, and the next request of the ongoing conversation, which resends earlier thinking blocks, fails with a 400.

*Cause.* Changing an entry in `tools[]` mid-conversation does two things. It restarts the prompt cache, and it invalidates the thinking blocks that Claude produced earlier in that conversation. On Claude Opus 5.6, Claude Sonnet 5.6, Claude Fable 5.2 and Claude Mythos 5.2, sending those blocks back returns a 400 on every account. Other models that run the same check may reject them too.

*Fix when `inline-tools-2026-09-15` is available.* Leave `tools[]` as first sent. Put the new text in a `tool_addition` block, inside a `{"role": "system", ...}` message appended to `messages[]`, with `tool` set to `{"type": "tool_definition", "definition": {...}}`. The earlier definition of that name is replaced from that position forward. This works on the Claude API, Microsoft Foundry, Claude Platform on AWS and Claude Models on Google Cloud (Anthropic managed).

*Fix without that beta.* No content block can alter a tool under its existing name. On Bedrock Mantle and Vertex, for example, the only header for tool changes is `mid-conversation-tool-changes-2026-07-01`, which works by reference. Freeze each tool's text for the life of a conversation, and let the revised wording take effect when a new conversation starts.

*Related check.* If the code was written against an earlier preview, both its beta header and its block shapes are deprecated. The current choices are `inline-tools-2026-09-15` and `mid-conversation-tool-changes-2026-07-01`, used with `tool_addition` and `tool_removal`.